**What are Warp's self-improvement loops built on?**

Skills. In the webinar "How Warp builds self improving agents on Claude", the topic "Self-improvement loops with skills" describes using skills as the substrate, meaning the underlying material the loop works on, for agents to capture, review and learn from human feedback. The webinar page says that Warp's agents study the corrections a team makes and rewrite their own skills to do better next time, so a feedback signal that is captured can be turned into a skill update. Zach Lloyd, Warp's founder and CEO, presents alongside Anthropic's Applied AI team.